A hobbyist named Tomasz built a Model Context Protocol (MCP) server for his home lab's config files. To tell clients how to form addresses, he invented his own placeholder style, `file:///<<PATH>>`, and wrote a note explaining how to swap the text in.

MCP schema version 2026-07-28 already defines the format. A `ResourceTemplate`, which describes resources available on a server, has a required `uriTemplate` field. Its value is a URI template according to RFC 6570, and it can be used to construct resource URIs. Tomasz should replace his custom markers with RFC 6570 syntax, where the variable sits in curly braces:

```json
{
  "uriTemplate": "file:///{path}",
  "name": "Project Files"
}
```

Both `uriTemplate` and `name` are required on the template. The server returns the template in its `resources/templates/list` result.